**Q: I have `text_editor_20250124` in my config from an older project. I assume that one string works for every Claude model?**

It doesn't. The Text Editor Tool, Claude's built-in tool for viewing and editing files, has versions, and the version you provide has to match the model you're calling. `text_editor_20250124` is for Claude models earlier than Claude 4. For Claude 4 and later models, use `text_editor_20250728`.

```python
# For Claude 4 and later models
text_editor = "text_editor_20250728"

# For earlier Claude models
text_editor = "text_editor_20250124"
```

If you move that older project to a Claude 4 or later model, change the string. Check your handler too, because the tool name differs: `str_replace_editor` with the older version, and `str_replace_based_edit_tool` with the newer one.